**My understanding is that the pulse engine writing `day_records.json` doesn't by itself mean the day is saved. Do I have that right?**

You do. Under the morning-plant-pulse skill in Anthropic's Claude for Manufacturing plugin, a day record is "computed, not stored" until a `set` has returned in the current run. The compute engine `pulse_compute.py` producing `day_records.json` only gets a record to the computed state. The skill tells Claude never to write that a day "is stored" or "was saved" on a run that could not publish. The one-line summary of the day's record in the reply states whether it was stored or not, alongside the key, `data_complete` and the gap.